**HTTP 403 from Delete RBAC Group**

When a Claude Enterprise organization tries to delete an RBAC Group over the Claude API and receives status 403, the body's `error.details.error_code` is the field to inspect. Delete RBAC Group has three specific error codes, two with status 400 and one with status 403, in addition to the general HTTP errors of any method. The one paired with 403 is `sandbox_egress_restricted`.